A team paying $10 / $50 per million input / output tokens for Claude Fable 5.1 can lower its rates to $8 / $40 by migrating. It would keep the 1M context window, the 128K synchronous output limit and the June 2026 knowledge cutoff. Adaptive thinking, where the model decides how much to think, would still be always on, and the Claude API's default effort would still be `high`. The cheaper model with these matching values is Claude Fable 5.2.